AI agents, coding, customer support, and financial analysis are the four kinds of work that Anthropic highlights for teams running its Claude models on Google's cloud. They range from agentic workflows and complex engineering tasks to ticket triage and predictive modeling. All four appear together as the listed use cases on Anthropic's page for Claude on Google Cloud.